**Code review: a revoke helper for Linked billing**

The pull request adds a Python helper for an app on Claude Platform OAuth (beta). It ends connections, the records that tie a customer's Claude organization to a user profile, using the `httpx2` package that ships with the Anthropic Python SDK.

```python
import httpx2

def revoke(profile_id, assertion_jwt):
    response = httpx2.post(
        "https://auth.claude.com/v1/oauth/revoke",
        json={
            "user_profile_id": profile_id,
            "client_id": "clid_01ABcDeFgHiJkLmNoPqRsTuV",
            "client_assertion_type": "urn:ietf:params:oauth:client-assertion-type:jwt-bearer",
            "client_assertion": assertion_jwt,
        },
        timeout=10,
    )
    if not response.json()["revoked_connection_ids"]:
        raise RuntimeError("Unlink failed")
```

**Target field.** The endpoint and client authentication fields are correct. We store each `connection_id`, though, so please send that. `user_profile_id` ends every connection our app has on the profile, including any that the customer made after we saved our IDs, while `connection_id` ends just one.

**Empty list.** An empty `revoked_connection_ids` means no connection was found to end, usually an already ended one or an unknown ID. Raise on `not response.is_success` instead, and confirm by checking whether the customer is linked. With `connection_id`, repeating the call is safe.

**Notification.** Anthropic emails the customer's Admin and Billing members for back-end unlinks by either route, `auth.claude.com` or the Claude API, though not for Console unlinks. Sending and delivery aren't guaranteed, so add our own message.

**Callers.** After this runs, requests billing the customer get `403 user_profile_billing_not_authorized`, or possibly `401 authentication_error` when sent with the customer's access token. Callers that must keep serving them can use `bill_to: "self"` at our cost.